**Email domain verification: effort and timing**

Email domain verification for a Claude Team or Enterprise organization takes one DNS record, added by whoever manages the organization's website domain. The domain can take up to two days to show as verified. Verification is one of the two steps, along with turning on Restrict organization creation, for stopping new personal Claude accounts on the domain. Staff invitations and the note announcing the AI use policy can go out right away, with the domain work following when IT is ready.